Some purchased material is cut away and some is ruined, so a plant has to buy more than ends up in the finished part. A quote accounts for this with a scrap allowance, added on top of quantity multiplied by price. That sum, with the allowance included, is how the `quote-build` skill in Anthropic's Claude for Manufacturing plugin defines the material line of its cost buildup.